**Q: I'm new to this. When the Zoom Video SDK hands my Windows app a raw frame, it's already RGB and ready to paint, isn't it?**

It isn't. As the Zoom plugin for Claude (Anthropic's knowledge-work-plugins repository) shows, the Raw Data Pipe's `onRawDataFrameReceived` callback passes a `YUVRawDataI420` object holding separate Y, U and V planes. You read the dimensions with `GetStreamWidth()` and `GetStreamHeight()`, and the planes with `GetYBuffer()`, `GetUBuffer()` and `GetVBuffer()`. Converting YUV to RGB is your app's job, and so is rendering the result to the window, for example with GDI, DirectX or OpenGL.

```cpp
void onRawDataFrameReceived(YUVRawDataI420* data) override {
    if (!data) return;

    int width = data->GetStreamWidth();
    int height = data->GetStreamHeight();

    char* yBuffer = data->GetYBuffer();
    char* uBuffer = data->GetUBuffer();
    char* vBuffer = data->GetVBuffer();

    // Your code converts to RGB and renders
}
```